**Coming back weeks later: new calendar or old one?**

The old one. In the worked example for the social-content-engine skill, in Anthropic's small-business plugin (knowledge-work-plugins repository), the second run for the made-up HVAC company Okonkwo Mechanical happens three weeks after the first. Claude opens the existing content calendar first instead of rebuilding it, then gives the owner a status report:

```
Since we last talked:
  Published:      6 posts (Jul 8 – Jul 25)
  Still queued:   2 posts (through Jul 29)
  Gap starting:   Jul 30
```

The report covers three things: what has already gone out, what is still waiting in the queue, and the date the content gap starts, meaning the point after which nothing is planned.